# Worked example: a pull request across two pushes

Suppose the pull request review crew from anthropics/claude-quickstarts has reviewed a pull request and filed findings B1 and B2, each proven by a failing test. A check run named `review-crew / mark` now sits on that head, saying that the crew reviewed it to the end and how many people must approve.

The author pushes again. The crew reviews only what changed since the marked head, although its classifier always reads the whole pull request. A force push, a merge into the branch or a missing mark would have brought a full review instead.

**Old tests.** Both proof tests run again on the new head with no model call. B1's test passes, so the comment says the bug was fixed since. B2's test still fails, so B2 stays. Had a test stopped running, its finding would read "its test no longer runs here; a person decides", leave the exit code and still count for people. An unproven finding would remain in the folded list with no test rerun.

**Names.** The bug hunting agent is told what is already filed and looks for new bugs. It finds one, which becomes B3, while B2 keeps its name.

**Fixes.** B2's fix still applies, still passes, and its earlier review neither failed it nor objected, so it stays in the offer at no model cost. The comment would mark it as carried, with tests rerun and no new review, but if B3 brings a new fix to review, the carried one is reviewed with it. A fix that no longer applied or passed would return to the patcher agent. Fixes to one file are checked in the order made, each on top of the one before.

If B2's fix had not stood originally, the patcher would get B2 again only if its file changed since the last review. Otherwise the comment keeps the patcher's earlier words.